Yuki, a technical writer, uses Claude Code both in a terminal and in the Claude Desktop app. A teammate's custom panel appears in one place and not the other, and she has been hunting for a switch to enable it.

The panel comes from a mod, a plugin that changes how Claude Code looks and behaves. Mods are on by default, so the version is worth checking, separately in each place. The terminal needs Claude Code v2.1.287 or later, which she checks from her shell:

```bash
claude --version
```

The Desktop app carries its own copy of Claude Code, where mods work from v2.1.286. There she opens a local session in the Code tab, enters `/status`, and reads the **Claude Code** row. If either version is older, she updates Claude Code or the Desktop app accordingly.